**Some site has a multi-line page title, and my crawler-style agent opens lots of tabs. What must I trim before reporting tab state to Claude?**

Remove the line breaks and watch the counts. The API enforces these limits on the `browser_state` block of the browser use tool (`browser_toolset_20260801`):

* A block may list at most 100 tabs and 200 state changes.
* Each `tab_id`, `title`, and `url` may be at most 4,096 characters.
* `tab_id` must be non-empty.
* None of those three fields may contain control characters, newlines included, or Unicode line or paragraph separators.

Passing these checks doesn't make a value safe. Titles and URLs come from the page and render into text Claude reads, and the length and character limits are a minimum, not a defense against prompt injection.